Someone who wants to look into New York City public records from inside Claude, whether about a property and its permits, a public school, city contracts and spending, an organization, or a neighborhood, can add a marketplace plugin made for that purpose. It presents the records along with their source references, context and coverage limits. The plugin is called Akil — New York City.